**Q: A labmate told me the bio-research plugin suggests spending an hour or two on Friday afternoons thinking about strategy. Is that accurate?**

It is. The Decision Tree Navigation skill in Anthropic's bio-research plugin recommends a weekly Level 2 (strategic) evaluation of 1-2 hours, ideally on Friday afternoon. That session is one part of a four-tier schedule:

- **Daily:** Level 1 work, meaning experiments, coding and analysis.
- **Weekly:** the Level 2 evaluation your labmate described.
- **Monthly:** a Level 3 field review, reading new papers and attending seminars.
- **Quarterly:** a Level 4 career check-in with a mentor.

The schedule belongs to Phase 2 of the skill's workflow, "Establish Your Rhythm."